**New admin here. Where do I click in the console to make the Salesforce plugin show up for our Claude Desktop users?**

You add the Salesforce plugin marketplace in the Enterprise Admin Console:

1. Go to claude.ai and open **Organization settings**.
2. Open the **Plugins** page under **Desktop 3P**.
3. Under **Plugin marketplaces**, click **Add**, then pick **Salesforce** under **From partners**.
4. Check that **Ref** in the new entry is `claude-prod-ga`.
5. Leave **Installation** empty and click **Save changes**.

The marketplace is then available, and each user installs the plugin once in Claude Desktop. The plugin's Salesforce tools also need a managed MCP server entry named `salesforce`, which you add separately on the **Connectors** page.